Keeping and sharing a blockchain analysis done in Claude involves five actions named in one Claude marketplace listing: saving results as Explorer queries (the connector's saved form for results), adding charts, building dashboards, scheduling refreshes, and sharing public links. The connector whose listing offers these actions to users is Allium, which queries and analyzes blockchain data in Claude.